**How the conversation grows during tool use (Anthropic Java SDK, beta Messages)**

Tool use is a series of rounds rather than a single exchange. A response from a model such as `Model.CLAUDE_OPUS_5_6` may contain `tool_use` blocks, each asking the application to run a tool. The application answers with `tool_result` blocks. After reading those results, the model can request further tools, so the application repeats the round for as long as the stop reason is `BetaStopReason.TOOL_USE`.

Every round appends exactly two messages to the request builder. The first is Claude's response, passed to `addMessage(response)` without edits and with any thinking blocks intact. The second is a single user message that holds one `tool_result` for each `tool_use` block, added through `addUserMessageOfContentBlockParams`. A response that asks for three tools therefore receives one user message with three results in it.

```java
while (response.stopReason().map(BetaStopReason.TOOL_USE::equals).orElse(false)) {
    List<BetaContentBlockParam> toolResults = response.content().stream()
        .flatMap(contentBlock -> contentBlock.toolUse().stream())
        .map(toolUseBlock -> BetaContentBlockParam.ofToolResult(
            BetaToolResultBlockParam.builder()
                .toolUseId(toolUseBlock.id())
                .contentAsJson(callTool(toolUseBlock))
                .build()))
        .toList();

    createParamsBuilder
        .addMessage(response)
        .addUserMessageOfContentBlockParams(toolResults);

    response = client.beta().messages().create(createParamsBuilder.build());
}
```

Here `createParamsBuilder` is the beta `MessageCreateParams.Builder` that produced the first `response`, and `callTool` is your own method that runs the requested tool and returns an object. `contentAsJson(Object)` accepts that object as the result's content, while `toolUseId` records which call it answers.

Writing the rounds yourself suits applications that want custom control over how tools execute. Without that need, the SDK's tool runner covers the same ground: it runs the tools and sends their results.